Working in the wrong workspace is an easy way to get stuck when submitting a Sign in with Claude OAuth app (beta) to Anthropic. A half-finished edit left unsaved on the **Settings** or **Appearance** tab also holds up publishing. Save everything, and if your app is a confidential client (one whose back end authenticates it), confirm that its **Client authentication** tab is configured. Then switch to the one place from which the Claude Console can send a review: your organization's default workspace.